The finance lead at a subscription business has been asked whether her team should connect its payment provider to Claude. Before answering, she wants a complete inventory of what the connection would bring.

The Stripe connector's page in the Claude marketplace gives her that inventory. It lists 11 tools, defined by the Stripe Model Context Protocol (MCP) server for AI agents to use:

```
stripe_implementation_planner
send_stripe_mcp_feedback
search_stripe_documentation
stripe_api_search
stripe_api_details
stripe_api_read
stripe_api_write
get_balance_summary
stripe_analytics
list_available_accounts_or_orgs
manage_stripe_accounts
```

These tools are the means by which an agent interacts with the Stripe API and searches Stripe's knowledge base, including documentation and support articles. If she decides to go ahead, the same page has an "Add to Claude" link.